Marlon runs identity for a logistics company. His team already has a workload identity federation rule that lets a deployment pipeline exchange its token for access to Claude, and now a newly created workspace needs to accept that same rule. He would rather script the change than click through it.

The Claude API has an endpoint for this, Add Federation Rule Workspace. A `POST` to `/v1/organizations/federation_rules/{federation_rule_id}/workspaces` enables an existing federation rule for a workspace. Marlon puts the rule's ID in the path, sends the workspace's tagged ID as `workspace_id` in the JSON body, and authenticates with an OAuth access token that has the `org:admin` scope. Admin API keys are not accepted. For token exchange into the new workspace to succeed afterwards, the rule's target service account also has to be a member of it.